**Same request on the wire, different message types in code**

The split of message types in the Anthropic SDKs for Claude API version `2026-10-21` does not alter the fields or values that get sent. What changes is how the SDK models a message: user, assistant and system messages each have a dedicated type, named `UserMessageParam`, `AssistantMessageParam` and `SystemMessageParam`, with `BetaUserMessageParam`, `BetaAssistantMessageParam` and `BetaSystemMessageParam` as the beta counterparts. The unions that gather them keep the familiar names `MessageParam` and `BetaMessageParam`.